**I've been refetching `tools/list` before every call because I thought MCP gave no caching guidance. Now I see `"ttlMs": 300000` in the result. What is it?**

That is caching guidance. In the Model Context Protocol (MCP) example for protocol version `2026-07-28`, the `tools/list` result is marked `"resultType": "complete"` and comes with two caching fields next to the `tools` array. They look like this:

```json
{
  "resultType": "complete",
  "ttlMs": 300000,
  "cacheScope": "public"
}
```

The `ttlMs` value is a freshness hint expressed in milliseconds, so `300000` tells you the tool list can be cached for five minutes. The other field, `cacheScope`, says who may reuse the response. The complete rules for both are defined by the caching utility in the MCP specification.